Preserving team focus was the purpose of one internal agent at Tribe AI. CEOs can create a lot of chaos for their teams, Jaclyn Rice Nelson told Anthropic, and she admitted being constantly tempted to send Slack requests. She said she now talks to an agent instead and can go into her next investor meeting with the data at hand. That agent is a go-to-market analyst that Tribe built with Claude.